Start by looking at how many bytes the second request of a Claude API conversation contains; that shows whether the API accepted `thread`. Only then collect timings, and collect them across full conversations using an eval or the application's own clock. Whole conversations are required because a message thread, which limits later calls to new messages, chains every continue to the last response's ID.